A creative lead at a skincare label dreads going through hundreds of ads by hand, an exercise that eats an afternoon. Anthropic's case study on Triple Whale describes a customer in a similar position. That customer used Triple Whale's Creative Analysis agent, one of the company's Claude-powered agents, to review 600 marketing assets. The process had taken five hours, and with the agent it took 10 minutes. According to the case study, the time saved let the customer's team focus on strategy rather than manual review. The result comes from one customer and one batch of 600 assets, and it concerns the same chore the creative lead is trying to shorten.